**I'm pretty new to advertising my products, and I have a feeling some of my ad money is going nowhere. Can Adspirer Retail Ads help me see where, or figure out what shoppers actually search for?**

Its marketplace listing says it can do both. Adspirer Retail Ads, a Claude plugin for running Amazon Ads and Walmart Connect retail media, can find products and search terms that are wasting spend. A search term is the phrase a shopper types when looking for something, so the plugin looks for waste at two levels: the items you advertise and the searches your ads are paying for. The listing also names shopper keyword research as a capability, which addresses your second question about the words shoppers use.